Months-long campaigns in a tabletop game master's prep tool still carry a workaround flag from an old bug that edited earlier messages. The tool runs on `claude-sonnet-5-6`, and the flag makes each Claude API request send `thinking.block_binding.prefix_mismatch_behavior: "drop_block"` with the beta header `thinking-binding-controls-2026-08-01`. That setting drops thinking blocks invalidated by the edit. The bug is fixed, and the developer wants the flag gone.

Clearing it immediately won't work, because each saved campaign still holds the change and the invalid blocks. First delete from the stored history the blocks that `"drop_block"` drops, which the response's `input_transformations` array lists. Keep the thinking Claude has produced since then. After that, the campaign can use `"error"`, the value that returns a 400 on a failing block, and it passes as long as nothing else in the conversation has changed.